The `settings` attribute of a Claude Tag Slack workspace, read through the Anthropic Terraform provider's `anthropic_beta_claude_tag_slack_workspaces` data source, has six members: `enabled` (whether Claude is on), `environment_id`, `guest_policy`, `instructions`, `model` and `reply_mode`. Values can come from different settings levels, such as the organization's Slack defaults, a workspace or a channel. Four of the members share one rule: for `enabled`, `environment_id`, `guest_policy` and `model`, the nearest level that sets the value decides it.